The internal inventory server at a furniture manufacturer is served over HTTPS, and a DevOps contractor has the company's CA bundle as a file. He needs that file to be available inside the pod that forwards Claude's requests, and he is considering building a custom image to hold it.

The Helm chart for MCP Tunnels (private beta) can mount it instead. MCP Tunnels connects Claude to MCP servers in a private network through the MCP Gateway, whose config comes from the fields under `gateway.config.*` in the values file. For `https://` routes, that config includes `upstream.tls`, and `upstream.tls.ca_file` refers to a CA bundle.

Any additional file that the gateway config references is mounted with two chart values: `gateway.extraVolumes` and `gateway.extraVolumeMounts`. The contractor sets both in his values file to mount the bundle, then points `upstream.tls.ca_file` at the mounted file.